# Worked example: creating an MCP tunnel for a Kubernetes cluster

Tomás operates a ticketing MCP server in a private Kubernetes cluster and wants agents in his organization's `support` workspace to reach it. His organization has access to the research preview of MCP tunnels on Claude Platform. He holds the admin role and can manage federation rules, so he plans on programmatic access, in which the tunnel stack in his cluster authenticates through Workload Identity Federation.

**1. Issuer first.** The stack will present tokens from the cluster, which makes the cluster its identity provider. Programmatic access needs a registered OIDC issuer for that provider. His organization has none, so Tomás opens the Workload identity page in the Claude Console and registers one on the **Issuers** tab. A stack presenting tokens from AWS IAM, Google Cloud or GitHub Actions would need an issuer for that provider instead.

**2. Workspace next.** The sidebar picker shows the default workspace. A new tunnel belongs to whichever workspace is selected, so he switches to `support` before touching the **MCP tunnels** page.

**3. Name.** He clicks **New tunnel** and enters `ticketing-prod`. The field can't be left empty, and colleagues will see this name in the tunnel list, on the detail page and in the agent MCP server picker. There's no domain to type; the Console assigns one in the form `abcd1234.tunnel.anthropic.com`.

**4. Rule.** He enables **Set up programmatic access** and creates a rule with the `workspace:manage_tunnels` scope. Because `support` isn't the default workspace, he adds the rule's service account to it and notes the workspace ID for Helm's `api.wif.workspaceId`.

**5. Create.** Clicking **Create tunnel** provisions the tunnel and opens its detail page. Connectivity still awaits the Helm deployment.